**Encoding `resource` in an MCP authorization request**

The `resource` parameter carries the canonical URI of the target Model Context Protocol (MCP) server, percent-encoded when it is placed in an authorization request. Under the MCP authorization specification, version 2026-07-28, a client accessing the server at `https://mcp.example.com` includes:

```
&resource=https%3A%2F%2Fmcp.example.com
```

The colon appears as `%3A` and each slash as `%2F`.